# How a Claude subagent conversation ends

In Anthropic's Python SDK orchestration mode example for the Claude API, `run_subagent(model: str, prompt: str) -> str` handles one workflow subtask. It is a nested agent loop with two tools, bash and `report_findings`, and it makes at most `MAX_SUBAGENT_TURNS` requests. Its return statements give three endings, each a string.

**A filed report.** This is the intended ending. On meeting a `report_findings` call, the loop stores the input as formatted JSON:

```python
case "report_findings":
    report = json.dumps(block.input, indent=2)
    output, is_error = "Findings recorded.", False
```

It still works through any remaining `tool_use` blocks in that response, so a bash command issued alongside the report does run. Then it returns `report` and sends no further API request.

**Plain text.** The loop records `response.content` as an assistant message first and reads `stop_reason` second. A value other than `pause_turn` or `tool_use` ends the subtask with the response's text blocks joined together. When that value is `max_tokens`, the text gains the suffix "(warning: subagent response was truncated at max_tokens)".

**An exhausted budget.** Running out of turns raises no exception. The caller receives "(subagent hit the turn limit before finishing)".

Three events look like endings but only use up a turn:

| Event | Loop's response |
|---|---|
| `pause_turn` | Sends the next request right away |
| `tool_use` without a report | Returns every `tool_result` block (`tool_use_id`, `content`, `is_error`) in a single user message |
| A call to an unrecognized tool name | Answers "unknown tool: <name>" with `is_error` true and continues |